An agent that tracks online antique auctions needs to drive a web browser only now and then. The developer marked the browser entry to load later, in the same place she marks her custom tools, and the Claude API rejected the request.

With the tool search tool (Claude 4.5 and later models), ordinary tools take `defer_loading` on their own definition. The browser use toolset, `browser_toolset_20260801`, and the computer use toolset, `computer_toolset_20260801`, are different. Each is one entry that groups several member tools, and a request with `defer_loading` at the entry level is rejected.

The fix is to remove the flag from the entry and set it for each member tool inside the entry's `configs` object. The value must also resolve identically on every enabled member: she can't defer some enabled members and leave others loaded, because a toolset defers and expands as a unit.